**Is a propagator registered automatically in OpenTelemetry for PHP?**

*Reviewing our tracing setup for the Anthropic PHP SDK. It has a `setPropagator` line that looks redundant to me, since surely OpenTelemetry installs a default propagator. We build the SDK in code. Safe to delete?*

Keep the line. When OpenTelemetry for PHP is built in code, it registers no propagator, so the default you are counting on isn't there. A propagator is the component that carries trace context in request headers. The setup for tracing Claude API calls therefore sets one explicitly, using `OpenTelemetry\API\Trace\Propagation\TraceContextPropagator`:

```php
use OpenTelemetry\API\Trace\Propagation\TraceContextPropagator;
use OpenTelemetry\SDK\Sdk;

Sdk::builder()
    ->setTracerProvider($tracerProvider)
    ->setPropagator(TraceContextPropagator::getInstance())
    ->buildAndRegisterGlobal();
```

Here `$tracerProvider` is the tracer provider you built, and the propagator instance comes from the static `getInstance()` method.